**The requirements matrix in SEP-1730**

The requirements matrix is a table in SEP-1730 (SDKs Tiering System), a Model Context Protocol (MCP) proposal created 2025-10-29 that now has Final status. It computes an MCP SDK's tier from three rows of input: protocol feature support, measured as a percentage from conformance tests; GitHub support stats, expressed in days; and documentation quality, which is self-reported. The fourth row, the tier itself, is derived from those three. SEP-1730 is kept as a historical record of the accepted design, so later protocol changes are not reflected in it.